Fable and Mythos models fall into two price groups on the Message Batches API, the Claude API's asynchronous bulk processing feature. The 5.2 generation, Claude Fable 5.2 and Claude Mythos 5.2, is charged $4 / MTok for batch input and $20 / MTok for batch output, where MTok means a million tokens. Claude Fable 5.1, Claude Fable 5, Claude Mythos 5.1 and Claude Mythos 5 are charged $5 / MTok for input and $25 / MTok for output. All three Mythos models have limited availability.